**`tool_choice` and prompt caching**

`tool_choice` is the Claude API parameter that sets whether Claude may, must or can't call tools. Its value affects prompt caching: a change between requests invalidates the cached messages. The tool definitions and the system prompt are unaffected and stay cached. For example, if one request uses `{"type": "auto"}` and the next switches the type to `none`, the messages portion of the cache is invalidated, while the cached tools and system prompt remain. The same holds under the SDK spellings `toolChoice` (Java, PHP) and `ToolChoice` (C#, Go).